Before creating a key for the Compliance API, check which Claude product the organization uses, because that settles the key type. An organization admin working in the Claude Console makes a Console Admin API key. A primary owner or organization owner working in claude.ai makes the other type, which is called a Compliance Access Key. Those two are the key types that the Compliance API uses.